`Anthropic.Models.Files` is the namespace for the Claude Files API in the Anthropic C# SDK. Import it to work with types such as `FileUploadParams`, which describes an upload, and `FileMetadata`, which an upload returns. The methods themselves, including `Upload` and `Download`, are called on `client.Files`. This non-beta form needs SDK 12.41.0 or later.

```csharp
using Anthropic;
using Anthropic.Models.Files;

AnthropicClient client = new();
```